**The advisor's `model` must support async tools**

The advisor's `model` field is subject to a compatibility check on the Claude Messages API. The advisor tool itself is supported together with async tools, the feature that answers slow calls with `status: "running"` and completes them later. The check applies when a request has the wait tool, a running result or a late result. In such a request, an advisor `model` without async tool support leads to a 400 error.